**Small gap or large gap between rows and total?**

How far apart the numbers are decides what to do next when project or project tag rows from the Usage and Cost Analytics API (a beta report, header `analytics-usage-cost-2026-08-24`) disagree with the overall figure. A mismatch confined to the final decimal places comes from rounding. For anything bigger, look first at whether your code skipped rows with an empty project or an empty tag value. The overall figure to measure against is what the API returns for an identical request sent without group-by values.